**Glossary: retention and oversight terms for Claude Models on Google Cloud (Anthropic managed)**

These entries apply to the offering in which Anthropic runs the Claude API and a Google Cloud project provides access and billing.

**Data processor.** Anthropic holds this role. Processing isn't confined to Google Cloud, since certain supporting services, Anthropic's trust and safety systems among them, work on data outside it.

**Data retention policy.** The offering has the same policy as the Claude API, and the policy's model-specific requirements apply as well.

**Zero data retention (ZDR).** An arrangement that an organization requests through its Anthropic account representative. An arrangement on a different Anthropic organization has no effect on the organization used for this offering. It also might not apply to every model. Review the retention terms before moving any workload that relies on ZDR.

**Covered Model.** A model, such as Claude Opus 5.6, that requires 30-day data retention unless the organization qualifies to use it under ZDR. The account representative can say whether an organization qualifies. Without that qualification, there are two paths: run the ZDR workloads on a model that lacks the requirement, or use one of the other ways to access a Covered Model.

**Admin Activity logs.** One of the two Cloud Audit Logs types that the offering's API routes belong to; the other is Data Access logs. Admin Activity logs are always on. They cover the encryption key routes and some other organization-level routes that the IAM permissions page doesn't list. They record that someone opened the Claude Console, though later actions there can go unrecorded.